**Q: Does Anthropic re-encrypt our history once we add a key to Claude Enterprise, and how long does that take?**

Existing data doesn't move to your key just because you add one. Customer-managed encryption keys (CMEK) on Claude Enterprise are not retroactive: data written before your key takes effect remains under Anthropic's key. The key takes effect up to a day after you add it.

Search indexes follow a similar rule. Content indexed before the key takes effect stays under Anthropic's key until that content is updated or deleted, and revoking your key doesn't lock it. Chats and project files added or updated after the key takes effect are indexed under your key.